**Self-test: computer use on bedrock-runtime and Claude Platform on AWS**

The computer use tool gives Claude desktop control through screenshots, mouse actions, and keyboard input. These exercises compare two AWS platforms that offer it.

**1. Name the models that are available on both Amazon Bedrock (bedrock-runtime) and Claude Platform on AWS.**

Eleven models qualify: Claude Fable 5.2, Fable 5.1, Fable 5, Opus 5.6, Opus 5.5, Opus 5, Opus 4.8, Sonnet 5.6, Sonnet 5.5, Sonnet 5, and Haiku 5.5. Those eleven are the entire available list for Claude Platform on AWS.

**2. What does bedrock-runtime add?**

It adds Claude Mythos 5.2 and Claude Mythos 5.1, for a total of thirteen available models. Claude Platform on AWS lists no Claude Mythos model for computer use.

**3. True or false: Claude Mythos 5 is on one of these two lists.**

False. It is on neither, since the Mythos entries on bedrock-runtime are versions 5.2 and 5.1 only.

**4. Do the beta models differ between the two?**

They do not. Each platform has computer use in beta for Claude Opus 4.7, Opus 4.6, Opus 4.5, Sonnet 4.6, and Haiku 4.5.

**5. What data handling status does the tool have, and for which endpoint?**

It is eligible for HIPAA readiness. It is also eligible for zero data retention, with restrictions for Covered Models. The applicable endpoint is `/v1/messages` when the request uses the `computer` toolset or tool.